Claude Cowork, Anthropic said its May 2026 data suggested, is used to assemble and structure the information people can use to act on their expertise. The company offered hypothetical illustrations: a lawyer might hand off document formatting and filing, a hiring manager might schedule meetings and synthesize interview feedback, and a team lead might produce the slide deck that explains a difficult decision.